**Q: The `.patch` files from the Claude Security plugin start with a block of `#` comments. I assume I have to strip those before `git apply` will accept the file?**

No, leave them in place. `git apply` ignores that header. Each `F<n>.patch`, named for a finding id such as `F1`, is the raw diff git wrote (`F<n>.diff`) with a `#`-comment header placed above the first `diff --git` line.

The header is there for you to read. It names the finding and gives the trust label (verified by a panel of agents). It lists the three claims, `targeted`, `no_new_vulnerability` and `behaviour_unchanged`, with their evidence, and it includes the one-line apply command. A coverage notice also appears when `untested` is true, meaning no test in the project's own suite exercises the patched code.